**From an identity token to a session created with cURL**

Your workload holds an identity token, and you want to create a Claude Managed Agents session (beta) from the command line with cURL. That identity token first has to be traded for an access token, an exchange that requires Workload Identity Federation to be configured; use its default `workspace:developer` scope. The resulting access token goes into the environment variable `ANTHROPIC_AUTH_TOKEN`. One warning applies: the variable wins over federation settings, so don't set it anywhere other than the shell where cURL runs.